**I learned that the `messages` array only takes `user` and `assistant` roles. A teammate put a system message in there. Is that a bug?**

No. The beta Messages API (`POST /v1/messages`) accepts `role: "system"` messages in `messages` alongside `user` and `assistant` messages:

```json
[
  {"role": "user", "content": "Can you explain LLMs in plain English?"},
  {"role": "system", "content": "Answer in three sentences."}
]
```

A system message's `content` is optional. It can be a plain string, or an array that holds text blocks, tool addition blocks and tool removal blocks. A tool removal block (`type: "tool_removal"`), for instance, withdraws a tool so that it is no longer offered to the model from that point onward. A system message with neither content nor `output_config` fields is rejected.